"We paid for the fast lane, so nothing gets turned away," says a comment in the code of an election-night results explainer, directly above a Claude API call that has no error handling.

The comment is mistaken. Priority Tier, the capacity commitment the publisher holds, makes the API prioritize its requests over all others, but it does not replace the regular rate limits. A request assigned to Priority Tier pulls from both pools: the Priority Tier capacity and the regular rate limits. If servicing it would exceed the rate limits, the request is declined.

The developer should handle declined requests and check expected election-night traffic against the regular rate limits as well as the committed tokens per minute. Service tiers are legacy, and Priority Tier remains usable only under an existing commitment until the contract ends.